**Design note: why an `ant` CLI admin session needs a cleanup step**

A normal `ant` CLI sign-in is confined to one workspace of a Claude Console organization. Adding `--admin` to `ant auth login` requests the `org:admin` scope alongside the usual scopes, and the result can modify the entire organization. An admin session leaves state behind in three places, each undone differently.

**The active profile is shared between shells.** After `ant auth login --profile admin --admin`, the CLI treats `admin` as its active profile everywhere. Any client in another shell that relies on the active profile, the `ant` CLI included, can act as an admin until this is reversed. If another profile exists, reactivate whichever one was active before the sign-in:

```bash
ant profile activate default   # when the earlier profile was default
```

With no other profile to return to, log out entirely so that the admin profile does not remain active:

```bash
ant auth logout --all
```

That command revokes the tokens server-side and wipes every profile and credential.

**The stored credential outlives a profile switch.** Activating a different profile does not delete anything, so the admin profile's credential stays on disk. Keeping it makes sense when the next admin session will use it. Otherwise, name the profile in a logout, which revokes its tokens on the server and deletes its credential:

```bash
ant auth logout --profile admin
```

**Environment variables are local to one shell.** An admin session unsets `ANTHROPIC_API_KEY` and exports the token as `ANTHROPIC_AUTH_TOKEN`, and both changes apply only where they were typed. Closing that shell discards them. To go on using it, unset `ANTHROPIC_AUTH_TOKEN` and, if you use an API key, set `ANTHROPIC_API_KEY` again.